# How to rotate an admin API key on a Claude apps gateway

The admin endpoints of a Claude apps gateway accept named static API keys, sent in the `x-api-key` header and declared in the `admin` block of `gateway.yaml`. Both `write_keys` and `read_keys` are arrays, so an old key and its replacement can be valid together while clients move over.

**1. Add the new key beside the old one.** The value must be 32 characters or longer. Give it a fresh `id`, because an `id` cannot repeat anywhere across `read_keys` and `write_keys`.

```yaml
admin:
  write_keys:
    - { id: ci,     key: "${GATEWAY_ADMIN_WRITE_KEY_CI}" }
    - { id: ci-new, key: "${GATEWAY_ADMIN_WRITE_KEY_CI_NEW}" }
  read_keys:
    - { id: reporting, key: "${GATEWAY_ADMIN_READ_KEY}" }
```

The gateway reads its configuration file once, at startup, so the new entry takes effect when the gateway next starts.

**2. Roll the clients.** Update each client to send the new value. While doing so, check what the client needs. Setting or deleting spend limits takes a write key, which can also list them. A client that only lists caps, fetches a cap by ID, or reads `/effective` can use a read key, since `read_keys` covers every `GET` endpoint and nothing else.

**3. Look at the audit log.** Each key is attributable because its `id` appears in the log as `admin-key:<id>`, here `admin-key:ci` and `admin-key:ci-new`. The `reporting` read key is enough to read `/audit`.

**4. Remove the old entry** from `write_keys`.

Past audit entries do not stay forever. The gateway sweeps `admin_audit` rows older than `audit_retention_days`, which defaults to `365`. The `spend` counter rows follow a separate field, `spend_retention_months`, with a default of `13`.